Ravi administers tools for a payments team. During outages his engineers copy numbers out of dashboards, wake colleagues by hand and paste the same note into chat. He asks how much of that Claude could take on.

The incident-response skill in Anthropic's Engineering plugin uses connectors, links to outside tools, when they are available. It refers to them by placeholder names, which the plugin's CONNECTORS.md file covers.

If `~~monitoring` is connected, the skill pulls alert details and metrics and shows graphs of affected metrics. If `~~incident management` is connected, it creates or updates the incident in PagerDuty/Opsgenie and pages on-call responders. If `~~chat` is connected, it posts status updates to the incident channel and creates a war room channel.

Each action depends on its own connector. If Ravi connects only chat, the channel actions apply, while the paging and metrics actions do not.